Archiving a Claude project doesn't reset its sharing permissions or remove its members. All members, permission levels and project knowledge are preserved, and everything is restored exactly as it was when the project is unarchived. To revoke someone's access, remove that person in the project's sharing settings. Sharing is available for classic projects on Team and Enterprise plans.